**Decision Guide: A Participant Is Leaving the Trial**

This guide draws on Section 7 of the NIH/FDA protocol template included with the clinical-trial-protocol skill in the `anthropics/healthcare` GitHub repository.

**Who is ending participation?** Either the participant withdraws voluntarily or the principal investigator (PI) discontinues them. A participant may withdraw, or stop the study intervention, at any time. Investigators should try to keep discontinuation and withdrawal from the study to a minimum except for safety reasons. The protocol should state which adverse events lead to stopping the intervention or to discontinuation or withdrawal.

**If the investigator is acting, on what grounds?** The customizable example text in Section 7.2 offers these:

- pregnancy
- significant non-compliance with the study intervention
- a clinical adverse event, laboratory abnormality, or other medical condition or situation that makes continued participation not in the participant's best interest
- disease progression that requires discontinuing the intervention
- an exclusion criterion, newly developed or not previously recognized, that precludes further participation
- inability to receive the intervention for a specified number of days or weeks

**Has the reason been captured?** Capturing it is important because it may affect whether the participant's data are included in the analysis of results.

**Can the participant be replaced?** Section 7.2 should discuss replacement if the trial allows it. Under the example text, someone who signed the informed consent form and was randomized but never received the intervention may be replaced. For someone who consented, was randomized, received the intervention and then withdrew or was discontinued, the author chooses between "will" and "will not" be replaced.

**How are their data analyzed?** That discussion does not go in 7.2. It belongs in Section 9, on statistics.